**Q: I'd love a nightly job that tells us when our Anthropic SDK pins fall behind. Do I really have to query PyPI, npm, NuGet and the rest one at a time?**

One URL covers them. Anthropic makes the latest versions available as JSON here:

```
https://platform.claude.com/docs/sdk-versions.json
```

It gives the latest version of the `ant` CLI, Anthropic's command-line tool for the Claude API, and of each client SDK: Python, TypeScript, C#, Go, Java, PHP, Ruby, and Rust (in beta). Your job can fetch that file and compare it with the versions you have pinned. Give major version changes extra attention, because each major version of a client SDK sends one API version by default.